**Q: Help! A spreadsheet vanished while Claude Desktop on 3P was running a task in my network folder, one that Windows keeps offline. Is it gone for good?**

It may be recoverable. Open the same folder and look for a new file with a name you don't recognize. If you see none, go to **View** in File Explorer and turn on **Hidden items**. That unfamiliar file can hold the latest contents of the missing one, and you can copy it to the original name.

In Claude Desktop on third-party (3P) on Windows, a shell command that renames or saves a file in a folder kept available through Offline Files can delete it from both the computer and the file server. For future tasks, work in a folder on `C:` instead.